A resource read response in the Model Context Protocol (MCP) is what the server sends back after a client asks for a resource, a piece of information exposed for inclusion in prompts. The response has three kinds of information in it. One is the actual content, which can be text or data. Another is a MIME type, which tells the client how to parse that content. The last is other metadata about the resource.